**Browser toolset `tool_use` blocks (Claude Messages API)**

`BrowserScrollToolUseBlock`, `BrowserWaitToolUseBlock` and the other browser tool use blocks in the Claude Messages API share one outline. Each has `type: "tool_use"`, an `id` string, a `caller` of type `ToolUseCaller`, an `input` object specific to the action, a `name` that states the action, and `toolset_name: "browser"`. Only the `input` type and the `name` value change from block to block. The wait block has this shape:

```
BrowserWaitToolUseBlock
  type: "tool_use"
  id: string
  caller: ToolUseCaller
  input: BrowserWaitInput
  name: "wait"
  toolset_name: "browser"
```